Billing for code execution, the Claude API's server-side tool for running code in a sandboxed container, follows two rules. When it is used with the web search or web fetch tools, it is free. In all other cases, an organization receives 1,550 free hours per month and pays $0.05/hour after that. An organization using 1,950 hours in a month without the web tools is 400 hours over and pays $20.